A sentence from Claude on Google Cloud's Vertex AI is assembled one word after another. Once Claude has picked a word such as "Quantum", that word joins the sequence, and the whole process runs again to decide what follows. Each newly chosen word becomes part of the text used in the next round. This repeating loop is what it means to call Claude's text generation an iterative process.